**Does my nightly database backup cover uploaded files?**

*We back up the database of our self-hosted Claude Managed Agents server every night, so I figured uploads were safe. I also assumed the server encrypts them.*

Neither is true. When the Files API (in preview on self-hosted servers) is on, each file's contents are held in the file store, meaning the bucket or directory that you provided. A backup of the database leaves those contents out, so your nightly job isn't protecting them.

The server also doesn't encrypt file contents. Both jobs fall to you as the operator: set up a backup for the file store in addition to the database backup, and encrypt the store yourself.